**Reference table: four events behind one refresh error**

Several different events make a token refresh in Sign in with Claude (beta) fail with `invalid_grant`. The table is for developers whose apps hold refresh tokens under a sign-in connection, the lasting link between an app and a user's Claude account that begins when the user approves offline access.

| Event | Where it comes from | Refresh result |
| --- | --- | --- |
| The user unlinks the app | claude.ai account settings | `invalid_grant` |
| The user clicks **Log out of all devices** | claude.ai | `invalid_grant` |
| The refresh token expires | The token itself | `invalid_grant` |
| The refresh token is replaced | For example, a later sign-in with offline access, which ends earlier tokens | `invalid_grant` |

**Row one in detail.** The control sits in **Settings > Account** on claude.ai, within the section titled **External apps you signed in to with Claude**. A user who unlinks there generates no notification from Anthropic to the app. The refresh token stops working at once, and the app's next refresh for that user returns the error.

**Reading the last column.** Every row ends in the same code, so an expired or replaced token looks exactly like an unlinked connection. Text shown to the user should therefore avoid naming a cause. "Please sign in with Claude again" is accurate for all four rows, while "You disconnected this app" is accurate for only the first.

**Response.** The handling doesn't vary by row. Consider the user signed out and have them sign in again with offline access. Where tokens are kept on each device, the user should be the one to start, because that sign-in ends their tokens on other devices.